# How to Debug a Zoom MCP Connection in Four Steps

The partner-built Zoom plugin in anthropics/knowledge-work-plugins gives a four-step debugging checklist in its MCP error reference. The steps follow, with related details from the same reference.

1. **Confirm tool discovery.** Make sure the client can discover the current MCP tool list through `tools/list`. Keep in mind that three servers exist as separate surfaces: the Zoom MCP server at `mcp-us.zoom.us/mcp/zoom/streamable`, the Zoom Docs MCP server at `mcp.zoom.us/mcp/docs/streamable`, and the Whiteboard MCP server at `mcp-us.zoom.us/mcp/whiteboard/streamable`. For Whiteboard auth, scopes and identifier mapping, use the plugin's dedicated Whiteboard MCP skill.

2. **Confirm that the bearer token is fresh.** The bearer token is the access token presented with each request.

3. **Verify the exact MCP-specific scopes.** Scopes are the token's named permissions, and checking only adjacent REST scopes is not enough. In the plugin's reported testing, `search_meetings` failed with an error naming `meeting:read:search`, and `get_meeting_assets` named either `meeting:read:assets` or `meeting:read:assets:admin`. Recordings have a recognizable pattern. If `get_recording_resource` fails on scope, or if recording search and listing work while transcript-capable retrieval fails, the token is probably missing `cloud_recording:read:content`. It may, for instance, hold list scope but no content scope. Add the missing scope and mint a new token.

4. **Re-discover the target.** Find the meeting or recording again through the tools, and do not reuse guessed IDs.